Four months was enough for one engineer, new to the codebase, to bring a rebuilt internet banking system to staff pilot. Along the way he selected a framework, worked out how to dismantle the existing system, and opted to drop the old internet banking APIs and use the more modern backend behind the bank's app. He did the work with Claude Code at Capitec, the South African bank.